**Greying out the right buttons in a model picker**

A prompt-testing playground lets users choose among Claude models. Each choice should enable or disable certain options and display size limits. The developer copies these details into a config file by hand, and the file goes stale whenever the lineup changes.

The Models API on Claude Platform lets code discover this information. For every available model it returns:

- a `capabilities` object, which tells you the capabilities that the model supports
- `max_input_tokens`
- `max_tokens`

The playground can call the Models API, read `capabilities` to decide which options to enable, and show the two token limits beside each model's name. Since the response covers every available model, the picker can be built from what the API returns rather than from the hand-edited file.